A corporate HTTPS proxy doesn't disqualify Claude Code sessions from the HIPAA configuration, an organization setting on Claude Enterprise plans. Sessions that go through one remain eligible as long as the proxy can reach the required hosts, which include `api.anthropic.com`, `claude.ai`, `claude.com`, and `platform.claude.com`. When the proxy inspects TLS, its certificate can be trusted through custom CA certificates. An LLM gateway or another custom `ANTHROPIC_BASE_URL` is a different kind of connection and isn't eligible.